# Questions and Answers: Adopting Claude's Web Fetch Tool

**Which platforms offer web fetch?**
The tool, which lets Claude retrieve full webpages and PDF documents, is stable on four: the Claude API, Claude Platform on AWS, Claude Models on Google Cloud (Anthropic managed) and Microsoft Foundry. All four offer it with and without dynamic filtering, the feature where Claude filters fetched content with code. On Foundry, Azure-hosted deployments are limited to the basic version.

**We use Claude Mythos Preview. Is the list the same?**
For Claude Mythos Preview, web fetch is available on the Claude API and Microsoft Foundry.

**What do the version names mean?**
`web_fetch_20250910` is basic fetch. `web_fetch_20260209` provides dynamic filtering only, and `web_fetch_20260309` pairs dynamic filtering with cache bypass. The newest, `web_fetch_20260318`, supports dynamic filtering and introduces response inclusion control for agentic workflows.

**Is it safe to enable everywhere?**
No. Where Claude processes untrusted input alongside sensitive data, the tool poses data exfiltration risks, and some risk persists despite the built-in safeguards. Use it only in trusted environments or when the data is not sensitive.

**Can a URL with an API key in it be fetched?**
Only if that key also appears in the system prompt or in the text of a user message. Otherwise Claude cannot fetch a URL that appears to contain a credential, whether a key or a password.

**Does Zero Data Retention eligibility mean that nobody keeps a record of the fetch?**
It does not. The tool is ZDR eligible (restrictions apply to Covered Models, and `web_fetch_20260209` and later are not eligible for Legacy ZDR or EFS ZDR by default), yet website publishers might keep request data such as fetched URLs and request metadata according to their own policies.